**Q: I figured the Agent SDK workshop's tool library already covers sending alerts and querying my warehouse. Can I build those agents straight away?**

No. Anthropic's Agent SDK workshop (anthropics/agent-sdk-workshop) lists both as ideas that need a new tool beyond the existing library.

The Alerting sentry idea needs a `send_notification` tool, for services such as Slack or PagerDuty. The Data quality monitor idea needs a `run_query` tool that runs SQL against your warehouse. In each case the tool is the missing capability, and you have to add it yourself. To start without that step, pick one of the workshop's ten ideas that use existing tools, such as Runbook auditor or Escalation router.